Halfway through a pilot at an accounting firm, the first tester opens Claude Desktop, is sent to the browser to log in, and lands on a Microsoft Entra error page reading `AADSTS900144`. The systems analyst had filled in the client ID and issuer and skipped the rest.

This sign-in authenticates the user to the firm's bootstrap server, the HTTPS endpoint that returns per-user configuration. The likely cause is an empty `bootstrapOidc.scopes`, a value that is required. Another sign of the same problem is the message `invalid_request: scope` from the identity provider.

The analyst fills `scopes` with a space-separated list that yields a token whose audience the server validates. In the MDM profile, `bootstrapOidc` goes in as one JSON string; separate values such as `bootstrapOidc.clientId` do not work and silently fall back to device-code sign-in.